**Postmortem: a lost migration script and an ignored warning**

*Setting.* This illustrative agent runs on the Claude Messages API with the beta advisor tool (type `advisor_20260301`, beta header `advisor-tool-2026-03-01`). A faster executor model does the work and consults a stronger advisor model, here `claude-opus-5-6`. The executor's system prompt contained neither of the two blocks that Anthropic suggests for coding tasks.

*Finding 1: repeated errors, no consultation.* One import error came back four times. The suggested timing block treats being stuck as a reason to call, and its signs are recurring errors, an approach that isn't converging and results that don't fit. Weighing a change of approach is another trigger. No briefing has to be written, since `advisor()` has no parameters and the task, tool calls and results are forwarded automatically.

*Finding 2: a green test overruled the advice.* The advisor flagged a null-handling gap, the executor's own test passed, and the warning was dropped. Under the suggested advice block, a passing self-test shows that the test doesn't check what the advice checks. Adapting is justified when a followed step fails empirically or when primary-source evidence, such as a file or paper, contradicts a specific claim.

*Finding 3: a silent switch.* The schema the executor had fetched pointed to one column, the advisor named another, and the executor switched without comment. The block asks for one more call: "I found X, you suggest Y, which constraint breaks the tie?" The advisor may have underweighted that evidence, and reconciling costs less than taking the wrong branch.

*Finding 4: unsaved work.* The session ended during the last consultation and the unwritten script vanished. On difficult tasks that final call belongs after file writes and test outputs are in the transcript, with the deliverable written, saved or committed first, because the call takes time.